After a trial period, a design agency's operations lead finds the accounts cluttered with test clients, duplicate expenses and a supplier entered by mistake. He asks whether stub, the accounting plugin listed in the Claude marketplace, can remove records as well as add them.

It lists ten deletion tools:

```
delete_client
delete_clients_bulk
delete_document
delete_document_line
delete_expense
delete_income
delete_journal_entry
delete_message
delete_product
delete_supplier
```

Clients appear twice, once as `delete_client` and once in the bulk form `delete_clients_bulk`. Documents also have two names, `delete_document` and `delete_document_line`. The remaining six refer to an expense, income, a journal entry, a message, a product and a supplier. For his cleanup, the names that match are the two client tools, `delete_expense` and `delete_supplier`.